# What `"off"` does in `skillOverrides`

`"off"` is the `skillOverrides` value that hides a Claude Code skill most widely. Besides hiding the skill from Claude, it removes the skill from the terminal `/` menu and from the command lists advertised to Remote Control clients and to Agent SDK callers. Knowing the name is no workaround: invoking a hidden skill by its full name returns the `skillOverrides` error instead of running the skill.